An IT administrator at a veterinary clinic group gets a request from the office staff, who want to handle their Webex calls through Claude. Before agreeing, he asks a practical question: exactly which actions are on offer, and does the list include changing or removing a meeting?

The Claude marketplace listing for the Webex Meetings plugin names eight tools:

```
webex-list-meetings
webex-create-meeting
webex-update-meeting
webex-delete-meeting
webex-get-meeting-status
webex-get-meeting-summary
webex-list-recordings
webex-list-transcripts
```

Going by the names, three tools list things: meetings, recordings and transcripts. Two get information about a meeting, its status and its summary. The remaining three create, update and delete meetings, so the answer to his question is yes: `webex-update-meeting` and `webex-delete-meeting` are both included. The plugin is added from claude.com/marketplace/plugins/webex-meetings with "Add to Claude."